**Q: No sandbox, no untrusted code, but our team wants each billed Claude call to use the customer's token. Refresh tokens for Linked billing: yes or no?**

Yes. Your back end's billing method settles the question for a Linked billing app (beta on Claude Platform), and sandboxes are only one reason to bill with customers' tokens.

* **Billing with customers' own OAuth access tokens:** turn **Offline access** on. Wanting the customer's token on every billed request puts you in this group.
* **Billing only with the operator service account's own credential:** leave **Offline access** off. The operator service account is the non-human account as which your back end calls the Claude API.

**Offline access** is on the app's **Permissions** tab in the Claude Console, and it lets the app ask for the scope that yields refresh tokens.